Two teams on Microsoft Foundry can see different model support for thinking budgets, and the reason is where their Foundry offering is hosted. The team hosted on Anthropic has four models listed: Claude Haiku 4.5 and Claude Opus 4.5 as available, Claude Sonnet 4.6 and Claude Opus 4.6 as deprecated. The team hosted on Azure has Claude Haiku 4.5 alone, as available. Both are using extended thinking, the legacy Messages API feature set with `budget_tokens` and `thinking.type: "enabled"`.